To produce a semester's worth of lesson plans, a curriculum-planning tool sends Claude five small requests and glues the replies together, because one large request failed when its Rust developer tried it. The seams show, with units repeated across parts. He would prefer one request and one complete answer.

For a large output limit, the Claude API Rust SDK expects a streamed request through `create_stream(params)` instead of `create()`. With the default timeout, `create()` fails before sending when `max_tokens`, the output cap, is above 21,333, and a limit of 64,000 is well past that.

```rust
let params = params.max_tokens(64000);
let mut stream = client.messages().create_stream(params).accumulate().await?;
let message = stream.final_message().await?;
```

Streaming does not force him to handle fragments. `accumulate()` makes the stream build the final message, and `final_message()` returns it complete, so the tool receives the semester plan as a single `message`.